**No Safety Notices this week, so nothing is waiting on us, right?**

*We alert the on-call person only when a notice comes in.*

That inference is unsafe. Safety Notices are messages from Anthropic, and they aren't a dependable reminder of open Safety Cases. A Safety Case with no file in your Case bucket (the bucket in your own cloud account where Anthropic can write Safety Case files) gets no automatic reminder. It can be open, with its 7-calendar-day window running, while the notice list stays quiet.

Drive your alerts from the Safety Cases themselves. Poll Claude Platform's Safety Cases API (beta, part of the Compliance API) with `updated_at[gte]`, and alert on any whose `status.type` is `open`.